An immunologist has RNA and ATAC measurements and wants to model them together with scvi-tools. His attempts keep ending in errors that mention MuData, the data object that the MultiVI model takes as input.

For this case, the bio-research plugin in the anthropics/knowledge-work-plugins repository has an entry in its scvi-tools environment setup reference. MuData errors are a known compatibility issue with versions of the `mudata` package below 0.2, and the reference gives this command as the solution:

```bash
pip install mudata>=0.2.0
```

The same reference names 0.2.0 as the minimum `mudata` version and marks it as required for MultiVI. Once the package is recent enough, the immunologist can set up his data with the MultiVI method for scvi-tools 1.x:

```python
scvi.model.MULTIVI.setup_mudata(mdata, rna_layer="counts", atac_layer="counts")
```